Pager alerts woke the developer of a hiking-trail database four times, each for an error on a helper that later finished its work. The one job that truly failed gave no reason.

These jobs are workflow runs in Claude Managed Agents (dynamic workflows, beta): agent-written programs whose agents work in session threads. When a model request is rate limited or the model is overloaded, a thread's own stream can get a `session.error` of type `model_rate_limited_error` or `model_overloaded_error`. The `retry_status.type` field separates the cases. With `retrying`, the server is retrying the request and the thread is still working, so no page is needed. With `exhausted`, the thread has failed.

If the workflow lets that failure end the run, the run ends with `program_error`, which doesn't name the cause. She finds it by reading the failed threads' events.